Output from Claude begins flowing into a civil-engineering report tool, goes quiet for several minutes, and then the Java program throws an error. The developer never configured such a cutoff.

It is a default of the Anthropic Java SDK. A stream delivers the reply incrementally, and once one has started, it fails if 5 minutes pass with no data arriving. The limit concerns silence, not total length.

To allow longer gaps, build a `Timeout` with a larger read duration and pass it as the `timeout` of the streaming request:

```java
Timeout.builder().read(Duration.ofMinutes(15)).build()
```

This tolerates 15 quiet minutes. Using `Duration.ZERO` as the read value removes the limit altogether. A whole-request `timeout`, such as `Duration.ofSeconds(30)`, is a separate matter: it ends any stream that runs past that duration.